**I copied an Admin API tutorial that lists workspaces and API keys, but my company is on Claude Enterprise. Should those calls work for us?**

No. Most of the core Admin API resources apply only to Claude Console organizations. For a Claude Enterprise (claude.ai) organization, three of them apply: the members endpoints, the invites endpoints, and organization info (`/v1/organizations/me`). Workspaces, workspace members and API keys aren't in that set.

Your credential differs as well. Enterprise organizations use an Enterprise Admin API key, which is created in claude.ai and not in the Claude Console.

If you were after usage or spend figures, you can call the Usage and Cost Analytics API. It is in beta and takes a key with the `read:analytics` scope.